**Saving time and tokens when the file is already known in Claude Code**

Letting Claude Code hunt through a repository for the relevant code works, but it takes longer and consumes more tokens than being told where to look. A developer who knows that a login problem lives in `src/auth/login.ts` can spare Claude that search by saying so in the prompt, written as `@src/auth/login.ts`. The condition is prior knowledge of the file. This prompting habit goes by the description "point at files when you already know them."